A `400` on a Plugins API `GET` request in a Claude Enterprise organization can result from the Compliance API being switched off. It occurs for a key that lacks both `read:plugins` and `read:org_audit` and relies on `read:compliance_org_data`. A `404` on every request during the same period points to a different kind of key, one with no organization of its own, which gets that status instead of `400`.